**Why most MCP tool metadata never reaches your app**

An MCP server can declare many metadata keys for a tool, but a TypeScript Agent SDK application sees at most two of them: `ui`, an object, and `ui/resourceUri`, a string that is the older top-level form of `ui.resourceUri`. Claude Code holds back the rest. Even those two arrive only if `mcp_tool_ui_meta_v1` appears in `capabilities` on the `init` subtype of the `system` message, which is not something you enable yourself. The filtered result is the `_meta` member of each `tools` entry in `McpServerStatus`, from Agent SDK v0.3.280 onward.